**Q: Our whole student roster turns over each semester, and the transition is always messy. What does the legal-clinic plugin offer for that?**

The legal-clinic plugin in Anthropic's claude-for-legal repository has a command for each end of the turnover. `/legal-clinic:semester-handoff` builds a transition memo for each case, aimed at the incoming cohort. `/legal-clinic:ramp` onboards the new semester's students to the clinic's procedures, tools and case-handling norms. The plugin's cold-start-interview skill, which is the professor's one-time setup, suggests that the professor make `/ramp` the first command they run themselves. Doing so shows the professor what students will see when the semester starts.